Whether hurrying a lone Claude Opus 5.5 agent cost accuracy on expert-written exam questions turned on who marked the answers. One model found a drop of 1.9 points whose 95% interval, 0.2 to 3.7 lower, stayed entirely on the losing side. The other found 0.9 points lower, with an interval (2.5 lower to 0.7 higher) too wide to call a change. The first was Claude Opus 4.6, the second grader; the other was Claude Opus 5, the main judge. Both graded Anthropic's Claude API test of the time-matters sentence and elapsed-time clock on Humanity's Last Exam.